**In-process teammates after exit and resume**

In-process teammates of a Claude Code agent team do not survive exiting and resuming: they are left stopped. In-process mode is the default, where teammates (independent Claude Code instances) are listed in the agent panel below the prompt input. If the lead, the session coordinating the team, can't reach a teammate after the resume, tell it to spawn a new one. This is a current limitation of agent teams, which are experimental.